**Design note: reporting that survives turning unified Claude on and off**

**Context.** An internal report tracks chat and Cowork activity for a Claude Enterprise organization. The new unified Claude experience (Chat and Cowork unified in admin settings) combines the two products and has its own reporting line, so the report must handle members gaining and losing access.

**Labels are permanent.** Consider one member across three periods:

| Period | Label on the usage |
|---|---|
| Before first access | Chat or Cowork |
| From the day access is first granted | Chat and Cowork unified |
| After the experience is turned off | Chat or Cowork again |

Earlier usage is not moved into the unified line, and unified usage keeps its label after a switch-off. The report should therefore keep reading unified data for past periods even when the experience is no longer on.

**Access can end in more than one way.** An admin can turn the experience off. It also becomes unavailable if the organization turns on customer-managed encryption keys (CMEK) after enabling it.

**Data access.** The Analytics API and the Cost and Usage API accept the organization's existing access keys. Any validation that compares responses with a fixed list of fields or products must be extended with the new ones.

**Fields to read.** In the Analytics API, rows for members, skills, and connectors include `chat_cowork_unified_metrics`. Its `chat` part describes chat activity, and its `sessions` part describes cloud sessions and the Cowork desktop app. Daily summaries add active user counts by day, week, and month, such as `chat_cowork_unified_daily_active_user_count`.

**Smart reports.** To point a smart report at the unified experience, choose "Chat and Cowork unified" among the products.